# Onboarding conversation: looking after Claude Platform user profiles

**New engineer:** We already create a Claude Platform user profile for every end customer. What is left to do afterward?

**Lead:** Three things. We check whether Anthropic has restricted or banned a profile, we update it when the customer's details change, and we delete it when they leave or ask us to erase their data.

**New engineer:** What do I need for those calls?

**Lead:** The `uprof_` ID we stored at creation, plus credentials for the organization that created the profile. Use the same ones it was created with.

**New engineer:** Can I subscribe to an event for restrictions and bans?

**Lead:** No. Those are called enforcement actions, and Anthropic sends no webhook when one opens or ends. We list profiles at regular intervals and compare two fields, `enforcement_status` and `enforcement_actions`, with the last values we saw. If a profile falls out of the restricted and banned list, either it shows no open action or it was deleted.

**New engineer:** Say I find a restriction. Do we shut the customer off?

**Lead:** Look for an end date. With one, we don't need to stop serving them, and that kind of restriction might apply to only some models. A restriction limits how Anthropic serves the customer until it ends, so some requests might still succeed.

**New engineer:** And a ban?

**Lead:** That one has no end date, and the customer can't clear it. Anthropic has stopped serving them wherever the ban applies and has no plan to serve them there again.